During a prototype, a developer at a bicycle-sharing company pasted the fleet tracker's access token into the agent's instructions. Now the tool is going to real dispatchers, and the token needs a proper home.

In Claude Managed Agents, vaults store the credentials that Model Context Protocol (MCP) servers require. An MCP server gives an agent tools for another system, here the fleet tracker. If that server uses OAuth, its tokens go in an `mcp_oauth` vault credential.

A self-hosted Claude Managed Agents server needs two things to store and refresh them. It refuses the credential unless it has an encryption key or a secret manager; the Kubernetes and Docker Compose installs set the key. The token endpoint's exact hostname must also be listed in `mcp.allowed_hostnames`. Without that entry, the server can't refresh the access token, and the agent loses access when it expires.